Marisol practices immigration law alone and doesn't use any team chat app. She asks whether she must sign up for one before she can manage skills that other lawyers have shared. With the `legal-builder-hub` plugin from anthropics/claude-for-legal, she doesn't. The plugin can work with Slack for new-skill and update notifications, but Slack is optional. Its `cold-start-interview` skill states that the core features, which are browse, install, QA and update, work with file access alone.

What she gives up is timing. Without Slack, update notifications are not sent proactively. They surface the next time she runs either of these commands:

```
/legal-builder-hub:registry-browser
/legal-builder-hub:auto-updater
```

If she later connects Slack, the notifications become real-time.